**Q: Need org usage analytics from the Rust SDK. Which method hits `/v1/organizations/analytics/usage`, and what type comes back?**

The method is `client.beta().organization().analytics().usage().list(UsageListParams)`, part of the beta namespace in the Anthropic Rust SDK. It sends `GET /v1/organizations/analytics/usage`, and awaiting the call returns `Page<BetaAnalyticsUsageItem>`. The `usage()` resource has no method other than `list`.

A neighboring resource has a similar name, so check which one you're calling. `client.beta().organization().analytics().usage_report().list(UsageReportListParams)` goes to `GET /v1/organizations/analytics/usage_report` and returns `Page<BetaAnalyticsUsageReportTimeBucket>`. For the plain `usage` endpoint, you want `usage()` with `UsageListParams`, and the items in the page are `BetaAnalyticsUsageItem` values.